**What Viberate music data provides**

Viberate music data, a plugin in the Claude marketplace on claude.com, supplies five kinds of information according to its own listing. They are real streaming numbers, social metrics, playlist placements, audience geography and chart rankings. The listing says that this data is available for millions of artists and tracks, and it gives no more exact count than that.